**Q: I'm fairly new to this. Every time I kick off a report export through an MCP server, I expect my Claude Code session to be stuck until it's done. Is that still how it goes?**

Not when the server runs that export as a task. With MCP tasks in Claude Code, announced as a public beta on Nov 6, 2026, a long job on an MCP server, such as a report export or a build, no longer holds up the session. Claude might, for instance, edit a file like refunds.js while the export runs, then get the export's result when it completes. The server must support tasks, and at the announcement the beta was available in the Claude Code terminal.